**Design note: attempt lifecycle for a streaming agent eval on the Claude API**

*Scope.* This note defines how the eval runner treats one attempt at a (case, rep) pair, where a rep is one trial of a test case. The aim is to keep infrastructure trouble out of the model's score.

*Transient errors.* Responses such as 429 and 529 are retried with jittered backoff up to a fixed number of attempts. If they went unretried they would read as failures, penalizing whichever variant or hour of the day happened to hit them.

*Time limit.* Every case has a hard ceiling on total wall-clock time. An inactivity timer alone was rejected because a hung streaming connection can send keepalives without end, so the timer never trips. A limit on total case time is the only mechanism that frees the worker slot, and it applies whether or not the stream appears live.

*Recording a timeout.* An attempt stopped by the ceiling is logged as a timeout in `errors.jsonl`, the sidecar that holds attempts with no scorable output. It never receives a zero.

*Re-running failed cases.* Where the runner repeats an entire failed case, grading follows the strict default: passing only on a retry counts as failing. Usage from all attempts is added up, including those whose grade did not land.

*Stored evidence.* For each (case, rep) pair the runner keeps the complete trajectory, covering messages, tool calls, tool results and errors, along with what the grader received and returned. Anyone puzzled by a score can then tell a model behavior from an eval bug without running the case again, which makes this the highest-leverage item for debugging.